**Q: I added Minutes Conversation Memory on an offline laptop and all its tools show up, so the install must be complete, right?**

A: Not necessarily. The extension starts and lists its tools even without the Minutes engine, and until the engine is present each tool tells you what is missing. Minutes needs that engine installed locally because it runs entirely on your machine. The extension normally downloads it on first run. If your machine cannot reach the internet, or you are on a platform without a published binary, install it yourself from https://useminutes.app:

- **macOS and Windows:** get the free desktop app, which includes the engine and keeps it updated.
- **Linux:** install the CLI from the same page.